**Odd sequence in a budgeted session with async tools: idle with `requires_action`, then `running` after I confirmed, then `budget_reached`, with no model call in between. Is my session broken?**

It's behaving normally. In a Claude Managed Agents (beta) session that has both a budget (a hard spend cap) and async tools, an idle event with `requires_action` can show up ahead of `budget_reached`. Once you send the confirmation or tool result, the session may switch to `running` again without making any model request, and then go idle with `budget_reached`.

Write your client so it tolerates that order. A `running` status after your reply doesn't prove that the session is still under its cap.